# Runbook review: Claude Tag environment and repository errors

An admin drafted a runbook for session start failures in Claude Tag, the Slack integration for Claude. The review below corrects four entries.

**Draft:** "If the environment picker lacks the environment we want, create it at `claude.ai/code`."
**Review:** Change this. Anything created at `claude.ai/code` belongs to one person's account, and the picker shows only environments scoped to the organization, so it would never be listed. Create an organization-shared environment from the **Cloud environments** page in admin settings at `claude.ai/admin-settings`, pin it on the scope (the channel or workspace being configured), and verify in a new thread.

**Draft:** "For 'That environment or repo isn't configured for Claude Code. Check claude.ai/code and try again.', ask the user to retry."
**Review:** This one is a configuration problem. It means the scope's pinned environment isn't set up, so the entry should send the admin to that environment.

**Draft:** "An error that names a repository is the same environment problem."
**Review:** Split it out. A start failure naming a specific repository that isn't available or isn't configured means the repository isn't granted for that channel.

**Draft:** "A channel rule's environment applies to every channel the rule matches."
**Review:** Add the exceptions. The line under **Environment** on a channel's page names the rule that sets it, but Slack Connect channels and channels with channel-only access don't use it. For other channels, open the rule from the **Channels** tab. If its page warns that the environment no longer exists or is limited to some members, pick a different environment or **Inherit**.